**Q: So the 16 non-research references in Binder Gauntlet's developability panel are all approved drugs, correct?**

A: Not all of them. The group is labelled "marketed or clinical", and it includes programmes that stopped. Vobarilizumab, a bispecific single-domain protein, stopped after phase 2. Neoleukin-2/15, a de novo interleukin-2 mimetic, is the parent of a clinical candidate that was discontinued in phase 1. The taldefgrobep alfa entry is only the adnectin domain, residues 244–340, of an Fc fusion whose phase 3 missed its primary endpoint. Among the marketed entries, ozoralizumab, a trivalent single-domain protein, is listed as marketed in Japan. The Binder Gauntlet back-tests page took these statuses from public record and did not re-verify them.